Suppose an earlier Compliance API Activity Feed response returned `activity_01DeFgHjKmNpQrStUvWxYzAb` as its `first_id`, and you now want the activities newer than that point. Send the saved value back with cURL, along with your Compliance Access Key and the version header:

```bash
curl --fail-with-body -sS -G \
  "https://api.anthropic.com/v1/compliance/activities" \
  -H "x-api-key: $ANTHROPIC_COMPLIANCE_ACCESS_KEY" \
  -H "anthropic-version: 2026-10-21" \
  --data-urlencode "limit=5000" \
  --data-urlencode "before_id=activity_01DeFgHjKmNpQrStUvWxYzAb"
```

The parameter that makes this a cursor-driven incremental read is `before_id`, and `limit=5000` sets the page size to its maximum.